**Long content and the cost of prompting techniques**

Every prompting technique takes up room in a model's context, the material that shapes its response. Anthropic's guide "Best practices for prompt engineering for 2026", published November 10, 2025, calls this cost context overhead. Examples, multiple prompts and detailed instructions all consume tokens, and the guide treats context management as a skill in its own right. It therefore advises using a technique only when it makes sense and justifies its usage.

Long inputs have historically raised a second difficulty, known as "lost-in-the-middle": models struggled to attend equally to all parts of a long context. According to Anthropic, modern AI models, including Claude 4.x, have significantly improved context awareness capabilities that help address this issue. The guide nonetheless recommends care with layout. Information in a long context should be structured clearly, with the most critical details at the beginning or the end.

Better context awareness might seem to remove the reason for dividing a large job into pieces, but Anthropic says that breaking large tasks into smaller, discrete chunks remains valuable. The justification is focus, not context limits. A narrow piece of work lets the model concentrate on a very specific set of requirements and scope. In the guide's words, "A focused task with clear boundaries consistently produces higher quality results than trying to accomplish multiple objectives in a single prompt." For complex work, the question it poses is whether focused subtasks would improve the quality and reliability of each component.